**Worked example: preparing for a deal meeting with Metal**

An associate at a firm has a meeting about a company and wants background from the firm's own records. The associate has added Metal, a plugin in the Claude marketplace, to Claude. Metal's listing says it can be used to find relevant firm history, review deal context, inspect source documents, map contacts and run approved workflows. The steps below match four of those uses to the listed tools by name; they are one possible order of work.

1. **Find firm history on the company.** The company tools are `search_companies`, `list_companies`, `list_company_tags` and `get_company`. Since the associate has one company in mind, `search_companies` followed by `get_company` fits the need.
2. **Review deal context.** Metal lists two deal tools, `search_deals` and `get_deal`.
3. **Inspect source documents.** The associate wants to read the underlying material, which points to `search_documents` and `get_document`.
4. **Map contacts.** For people, the listing provides `search_people` and `get_person`. It names separate tools for users (`search_users`, `get_user`) and for teams (`list_teams`, `get_team`).

One condition applies to all four steps. According to the listing, Metal does this work while respecting each user's Metal permissions, so the associate's own permissions in Metal apply to the searches and lookups. The fifth use, running approved workflows, is not needed for this meeting.